Every Friday, a developer at a community radio station deletes stray scripts from the playlist scheduler's repository by hand. Her coding agent, which runs on a current Claude model (Claude 4.6 or later), wrote them while trying out fixes.

Claude's latest models sometimes create such files as a temporary scratchpad for testing and iteration, and doing so can improve agentic coding results. To minimize how many are left behind, she can tell Claude to clean up after itself. Anthropic's sample instruction reads:

```text
If you create any temporary new files, scripts, or helper files for iteration, clean up
these files by removing them at the end of the task.
```

The wording still allows Claude to create helper files while it works. It asks only that they be removed once the task ends, which moves the cleanup from her weekly chore into the agent's own job.